Missing context, and not a shortage of model intelligence, is why autonomous agents struggle with work-related tasks, according to what Asana has seen. The market tends to treat collaboration as a limit on how autonomous an agent can be, but this finding led Asana to the opposite view. "Collaboration is what makes real autonomy possible," said Arnab Bose, Asana's Chief Product Officer, when Anthropic interviewed him about Asana AI Teammates.